**Someone told me self-hosted workers for Claude Managed Agents only run with the newest Opus. Can I use Haiku or an older model?**

You can. Self-hosted Managed Agents workers (beta, on the Claude API and Claude Platform on AWS) support 20 models across five families:

- **Fable:** `claude-fable-5-2`, `claude-fable-5-1`, `claude-fable-5`
- **Mythos:** `claude-mythos-5-2`, `claude-mythos-5-1`, `claude-mythos-5`, `claude-mythos-preview`
- **Opus:** `claude-opus-5-6`, `claude-opus-5-5`, `claude-opus-5`, `claude-opus-4-8`, `claude-opus-4-7`, `claude-opus-4-6`, `claude-opus-4-5-20251101`
- **Sonnet:** `claude-sonnet-5-6`, `claude-sonnet-5-5`, `claude-sonnet-5`, `claude-sonnet-4-6`
- **Haiku:** `claude-haiku-5-5`, `claude-haiku-4-5-20251001`

Two of the IDs carry a date suffix, `claude-haiku-4-5-20251001` and `claude-opus-4-5-20251101`, so copy those in full. The only supported Sonnet ID below version 5 is `claude-sonnet-4-6`.